Click-to-expand works on every element of the inline literature map that Claude draws from a set of papers. When a user clicks an element, Claude expands it, leaving the map where it is and opening the detail underneath. Clicking a tension line, the link that marks a disagreement between two camps of papers, surfaces which papers are involved in that disagreement.